**Retiring a wrong credential after an MCP tunnel setup mix-up**

Revoking a credential ends its other uses, so identify what was wrongly saved as a Claude Enterprise MCP tunnel's setup token before acting; it remains valid in the meantime. An API key or other token should be revoked after you check where else it's used. If it is another tunnel's setup token, look for it on the page of the tunnel that owns it. One kind gets replaced rather than revoked: a connect token in use by an install. Research preview tunnels require release 3.0.0 or later for these steps.